Last year Bjorn wrote a small script for his university's Claude Desktop deployment, and it has run without trouble since. Now research programmers will use Claude Code in the terminal under the same central configuration, and he plans to skip the script in his checklist because it already works.

He shouldn't skip it. When a Claude Desktop third-party (3P) organization manages Claude Code from the Enterprise Admin Console, two kinds of script need attention before the rollout: a **Helper script** on the **Connection** page, and an **OTLP headers helper script** on the **Telemetry & updates** page. If the organization uses either one, it must be installed for Claude Code in the terminal. A script that works in Claude Desktop can fail in the terminal, so Bjorn's experience with the desktop app doesn't show that the programmers' terminals are ready.